**Keeping newly added MCP tools off until reviewed**

The operator of a Model Context Protocol (MCP) server can add tools, and a developer may want those additions to remain disabled pending review. A related need arises when an agent uses a handful of tools from a large server. Claude Managed Agents (beta) answers both with one pattern: enable the approved tools individually in the `configs` array of the `mcp_toolset` and set `default_config.enabled` to `false`. Here only `get_issue` is on:

```json
{
  "type": "mcp_toolset",
  "mcp_server_name": "github",
  "default_config": { "enabled": false },
  "configs": [{ "name": "get_issue", "enabled": true }]
}
```